A running-club app already has a backend function that returns current conditions for a city, and its coaching agent should call it before suggesting a workout.

Claude Managed Agents handles this with a custom tool, which your application executes. The definition goes in the agent's `tools` array:

```json
{
  "tools": [
    {
      "type": "custom",
      "name": "get_weather",
      "description": "Fetch current weather for a city.",
      "input_schema": {
        "type": "object",
        "properties": {
          "city": { "type": "string", "description": "City name" }
        },
        "required": ["city"]
      },
      "permission_policy": { "type": "auto" }
    }
  ]
}
```

`permission_policy` is a sibling of `input_schema`, not a field inside it. Its options are `always_allow` (the default), `always_ask` and `auto`. When the session emits `agent.custom_tool_use`, the app checks `evaluated_permission`. It runs the function on `allow`, or on `ask` after approving with a `user.tool_confirmation`, and then sends a `user.custom_tool_result`. A denied call is not run and gets no result.